`execution_identity` was added to Managed Agents agents in the API support of the google-cloud-sdk package, part of Anthropic's TypeScript SDK repository (anthropics/anthropic-sdk-typescript). It arrived in version 0.1.0, released on 2026-10-14. The addition was one of two features in that version, and the other was native client support for OpenTelemetry tracing.